Region binding ties each Claude Platform on AWS workspace to a single AWS region. That region determines the gateway endpoint a client calls and where AWS-side resources, namely IAM, CloudTrail and billing, are scoped. Model inference sits outside its reach, so the region says nothing about which data center runs the model. Inference location is a separate setting, made with the `inference_geo` parameter on each request (Claude 4.6 and later models) or with a default configured on the workspace.